The agent has answered, and you want to read the exchange in your terminal as ordinary text. For a Claude Managed Agents session that means listing the `user.message` and `agent.message` events and keeping `content.0.text` from each, which is the first content block only. The user's line then appears above the agent's reply. In the `ant` CLI the command for this is `ant beta:sessions:events list`:

```bash
ant beta:sessions:events list --session-id <session_id> \
  --type user.message --type agent.message \
  --transform 'content.0.text' --raw-output --format auto
```